A product manager sees her feature listed in the weekly launch memo with the label "needs review" and asks whether legal has decided that it is a problem. It hasn't. The memo comes from Launch Radar, a managed-agent template in Anthropic's claude-for-legal repository that scans a launch tracker, and its README says the agent is not a replacement for the product counsel. The work is divided this way: "This agent triages. A lawyer reviews, flags, decides." Each "needs review" item is "a lead, not a verdict," meaning that a product counsel should look at the launch. The reason is that triage is a routing decision rather than a legal review. The same limit applies to her colleagues' launches: "FYI" does not mean a launch is fine, and "skip" does not clear it. Her answer comes from the lawyer.